**`output_config` on a `fallbacks` entry**

`output_config` on a `fallbacks` entry sets output parameters for that substitute model's attempt in the Claude Messages API. With the `server-side-fallback-2026-07-01` beta header, it is combined with the request's `output_config` one field at a time. Leaving out `format` uses the request's `format`, while `"format": null` runs the attempt without a format. Setting the whole `output_config` to `null` runs the attempt without a format or a task budget, at the fallback model's default effort.

```json
{
  "fallbacks": [
    {"model": "<substitute model>", "output_config": {"format": null}}
  ]
}
```